To regenerate the simulated inventory CSVs for Anthropic's StockPilot workshop, a participant runs `uv run seed`; those files live in `data/`. The 12 eval tasks, along with graders and the CLI, are in `evals/`. The 5 skill files, which add up to 400 lines, sit in `.claude/skills/`. The 12 legacy tools that the inventory agent finds as `./tools.py` in its sandbox are uploaded from `agents/sandbox_tools.py`.